A property-management chatbot written in Go tags requests with building-owner names in its own logs. The owners will soon apply to Anthropic for no data retention, and the developer wonders how Anthropic will know whose request is whose.

Log tags won't do it. On Claude Platform, the vendor creates a user profile for each end customer applying for zero data retention (ZDR), with the access type set to `application`, which is the default. The field's spelling depends on the language:

- `access_type` is the base name.
- Java and PHP use `accessType`.
- C# and Go use `AccessType`.
- The CLI uses `--access-type`.

This developer therefore works with `AccessType`. Once a profile exists, each request made for that building owner is attributed with the user profile's ID.